A comment on the Security posture page in claude.ai disappears for good when its attestation is cleared. There is no undo, and the identity of the person clearing makes no difference. The author is also not the only one who can alter a comment. Replacing or deleting comments, even those a different member saved, is open to a member whose custom role has **Can manage**.